# Reading an agent log: why are Claude's thinking blocks empty, mixed, or missing?

A Ruby agent calling Claude Sonnet 5.6 through the Messages API logs every thinking block. Three patterns in such a log have ordinary explanations, most of them tied to `thinking.display`, the option that sets which text the blocks hold.

**Blocks are present with no text.** The request ran under `"omitted"`, the default on Sonnet 5.6. Reasoning blocks and progress update blocks are both empty under that value. A streamed response sends no thinking text in this mode, which lets the answer begin sooner. The charge does not shrink, because `display` leaves generation, billing, and the signature as they were.

**Progress notes look just like reasoning.** This is `"summarized"`. Progress update blocks carry summary text, and no marker separates it from a reasoning summary. Two beta values treat those blocks differently: `"updates"` (header `thinking-display-updates-2026-08-18`) gives them summary text while reasoning blocks stay empty, and `"titles"` (header `thinking-display-titles-2026-12-01`) gives each at most one title.

**A turn has no thinking block.** Under adaptive thinking, Sonnet 5.6 determines whether to think. When it skips thinking, no block is returned, and no `display` value brings one back.

To see text during an investigation, change the value for just the requests being examined, since it may vary from request to request:

```ruby
def thinking_for(debug)
  { type: "adaptive", display: debug ? "summarized" : "omitted" }
end
```

The method returns a plain hash, where the key is `display:`. In the typed Ruby class the same option is named `display_`, so a search of the codebase for display settings should cover both spellings.